Retiring an environment in Claude Managed Agents (beta) without interrupting sessions that already depend on it is possible, but the step cannot be undone. Those sessions continue, the environment becomes read-only, and any new session is barred from referencing it. Check the environment ID before sending the request, because nothing reverses it afterwards. The operation is ArchiveEnvironment:

```
POST /v1/environments/{environment_id}/archive
```